A meal-kit company's internal gateway forwards Claude traffic to several providers, and its `bedrock-runtime` adapter was written around Converse. The team wants its `claude-opus-5-5` menu assistant to receive new instructions mid-chat on every route while keeping cache hits.

Mid-conversation system messages fit, and they consist of a `role: "system"` message appended to `messages` in place of an edit to the top-level `system` field. The feature is stable on the Claude API, Claude Platform on AWS, Amazon Bedrock, Microsoft Foundry and Claude Models on Google Cloud in both its Anthropic managed and Google managed forms.

One route needs work. On Amazon Bedrock's `bedrock-runtime`, support comes through InvokeModel only, and Converse is excluded. The gateway's adapter has to send these requests with InvokeModel before the assistant can use the feature there.